**What MCP resources are good for**

Resources, the read-only data endpoints of a Model Context Protocol (MCP) server, are ideal for four kinds of work:

- providing autocomplete data, like document lists
- fetching file contents or database records
- exposing configuration data
- serving any read-only information that the client needs

A server might, for example, offer a list of document IDs at `docs://documents` so that the client has data for autocomplete.